**Hover cards that show the supporting sentence**

A museum's audio-guide editor uses Claude to draft exhibit notes from online articles. Curators want to hover over a claim and see the passage behind it, and the developer has been guessing at matches with fuzzy text search.

Setting `"citations": {"enabled": true}` on the Claude API's web fetch tool replaces the guessing. A text block that makes a cited claim then has a `citations` array, and for a fetched text document an entry has type `char_location`:

```json
{
  "type": "char_location",
  "document_index": 0,
  "document_title": "Article Title",
  "start_char_index": 1234,
  "end_char_index": 1456,
  "cited_text": "Artificial intelligence is poised to revolutionize healthcare delivery..."
}
```

The hover card can display `cited_text` under `document_title`. For highlighting, `document_index` identifies the document, while `start_char_index` and `end_char_index` give the character location of the passage.